**I'm starting a little bakery and I'm stuck on both a name and a web address. A friend said the Squarespace plugin for Claude can help with that part too, and that it isn't only for people running shops. Was she right?**

She was right. With the Squarespace plugin from the Claude marketplace, you can ask Claude for name ideas that fit your business, and you can ask whether a particular domain is available and what it costs. Two of the plugin's tools deal with domains: `squarespace_generate_domain_names` and `squarespace_search_domains`. For a bakery, that means you could describe the business, ask for name ideas, and then ask about the availability and price of a domain you like.